The CONTRIBUTING-skills.md template in Anthropic's single-agent-loop-kit repository gives this advice about the central agent team, the group that owns a shared agent's system prompt and end-to-end eval: "Keep the central team small. Its job is end-to-end quality, not writing every skill." Skills belong to the domain teams under the template, which leaves the central group concerned with how well the agent performs as a whole.